**One cloud, two offerings: when the pair agrees and when it differs**

Google Cloud, AWS and Microsoft Foundry each provide two routes to the browser and computer use SDK toolsets, the beta Python and TypeScript classes that connect Claude to a browser or desktop through the Messages API. The relationship between the two routes is different in each case.

*Google Cloud: identical lists.* Claude Models on Google Cloud is offered as Anthropic managed and as Google managed. Both carry the Claude API's 14 models, so model support gives no reason to prefer one.

*Microsoft Foundry: one list contains the other.* Foundry hosted on Anthropic includes everything that Foundry hosted on Azure lists, and more. Claude Opus 5.6, the Claude Fable models and the Claude Mythos models are all missing from the Azure-hosted list. A developer who wants any of them on Foundry chooses the Anthropic-hosted variant.

*AWS: each list has something the other lacks.* Amazon Bedrock supports 10 models: Claude Haiku 5.5, Claude Sonnet 5 and 5.5, Claude Opus 4.8, 5 and 5.5, Claude Mythos 5 and 5.1, and Claude Fable 5 and 5.1. Measured against the Claude API, it omits Claude Sonnet 5.6, Claude Opus 5.6, Claude Mythos 5.2 and Claude Fable 5.2.

Three of those omissions have another home on AWS. Claude Platform on AWS lists Claude Sonnet 5.6, Claude Opus 5.6 and Claude Fable 5.2. The advantage reverses for the Mythos family, where Amazon Bedrock alone has entries, Claude Mythos 5 and Claude Mythos 5.1. The fourth omission, Claude Mythos 5.2, is on neither AWS list. An AWS team that wants to compare Claude Mythos 5.1 with Claude Opus 5.6 on the same toolset agent needs both offerings.